**Generating context for a single chunk before embedding it**

A chunk cut out of a larger file often lacks the context needed for good retrieval in a RAG (Retrieval Augmented Generation) system. To have Claude describe where one chunk belongs, a developer needs to supply both the whole document and that chunk. The Claude Cookbook guide "Enhancing RAG with Contextual Retrieval" (September 13, 2024) wraps this step in a Python helper named `situate_context`, with the document as first argument and the chunk as second. Because the helper hands back the complete API response, the description itself is found in the first content block.

```python
response = situate_context(doc_content, chunk_content)
context = response.content[0].text
```